**Manually approve and Automatically approve on migrated scheduled tasks**

**Manually approve** is the permission mode given to a scheduled task that uses folders or files on the computer when it migrates to Claude Enterprise from Claude (third-party), the Claude Desktop setup on a cloud provider. If Claude Desktop then moves the task to the cloud and the organization allows the **Automatically approve** mode, the task changes to **Automatically approve** at that move. In either mode, a moved task's runs read, change and run commands on files in its folders without approval, and delete only with approval.